Marcus, a broker, has a client meeting tomorrow. The client wants to see buildings in one part of town, learn what a certain landlord holds, and know whether rents are climbing and units are filled. Yardi Matrix, a real estate market intelligence plugin in the Claude marketplace, covers each of these requests according to its listing. The listing says it can search properties in three ways: by location, by owner or by risk profile. It also says the plugin can pull rent trends and occupancy metrics. Marcus could use a location search for the neighborhood and an owner search for the landlord, then ask for rent trends and occupancy metrics to answer the remaining questions.